One client of a two-lawyer firm insists on terms that depart from the firm's usual positions, and the lawyer handling the file doesn't want those exceptions applied to anyone else. The employment-legal plugin in Anthropic's claude-for-legal repository gives them a home in `matter.md`, the file its matter-workspace skill writes for each engagement. The "Matter-specific overrides" section is for "Any deviation from the practice-level playbook that applies to this matter and only this matter." The template's sample entries cover a liability cap, tone and governing law:

```markdown
- [e.g., "LoL cap: client requires 24 months, not house standard 12."]
- [e.g., "Tone: relationship-preserving — counterparty is a strategic partner."]
- [e.g., "Governing law: must be English law, not Delaware."]
```

The intake interview that runs with `/employment-legal:matter-workspace new <slug>` asks for these overrides.